`github.com/modelcontextprotocol/go-sdk/mcp`, imported under the alias `mcpsdk`, supplies the MCP (Model Context Protocol) client and session when a Go program feeds MCP tools to the Claude API's beta tool runner. `mcpsdk.NewClient` takes an `Implementation` holding a name and a version and builds the client. Calling `Connect` on that client with a `CommandTransport` returns the session together with an error.

```go
import mcpsdk "github.com/modelcontextprotocol/go-sdk/mcp"

mcpClient := mcpsdk.NewClient(&mcpsdk.Implementation{Name: "my-app", Version: "1.0.0"}, nil)
session, err := mcpClient.Connect(ctx, &mcpsdk.CommandTransport{Command: exec.Command("mcp-server")}, nil)
if err != nil { log.Fatal(err) }
```